Vibe AI is a plugin listed in the Claude marketplace. It brings four kinds of meeting material into Claude: transcripts, summaries, action items and memos. That material comes from meetings recorded with Vibe Bot and Vibe Dot. The marketplace page describes the plugin in one line as "Transcripts, summaries, action items, and memos from your Vibe Bot and Vibe Dot meetings" and offers an Add to Claude link.